An operations analyst at a growing nonprofit is writing a script to pull the full list of the organization's Zoom users into a report, and she is deciding how many records to request at a time. Asking for as many as possible per request looks like the simplest choice. The user management doc in the rest-api skill of the partner-built Zoom plugin, part of Anthropic's knowledge-work-plugins repository, flags this decision as a pitfall, worded "Page size vs plan limits."

Page size is the number of users returned in one page when listing users with pagination through the Zoom REST API. The doc gives no figures for page size or for the limits. The analyst should therefore weigh her chosen page size against the limits of the nonprofit's plan before fixing a value in the script.